Three turns ago, Dmitri agreed to an approach for his game's inventory system that turned out to be wrong. Claude Code has edited several files since then, and he is now asking it to patch the patches, which makes the tangle worse.

He does not have to fix forward. The `/rewind` command in Claude Code rolls back to an earlier point in the conversation, and the rollback includes the file changes Claude made along the way. It works as an undo for the conversation and Claude's edits together. The feature behind it is called checkpointing, which is automatic, so Dmitri did not need to set anything up beforehand. He types `/rewind`, picks the point before the inventory design went sideways, and describes a better approach from there.